An EV charging network is opening a second region and plans a second self-hosted Claude Managed Agents deployment there. To move fast, an engineer proposes copying the first deployment's settings file whole, signing secrets included, so that charger-diagnostics agents can get OAuth tokens on day one.

The copy breaks a prerequisite of workload authorization grants (WAG, in beta), the short-lived signed tokens that a server trades for a per-agent access token. Grants need an issuer and signing key that no other deployment uses. Those settings live under `agent_identity` in the settings file, so the new deployment needs its own values there.

The key deserves careful handling in both regions. Whoever holds it can sign as any agent. If it leaks, it keeps working until every authorization server has dropped it.